**Does a normal uninstall of Claude Science on Windows wipe the user's conversations?**

No, a standard uninstall leaves them in place. For the now-closed Claude Science desktop app on Windows, three routes behave the same way: removing it from Windows **Settings**, running the uninstall entry's `QuietUninstallString`, or using the command line:

```
claude-science uninstall
```

Each one removes the program and the sandbox state. The data directory, which holds conversations, artifacts and workspace files, is kept, and so is `%LOCALAPPDATA%\ClaudeScience`, where launch logs and state are written. Adding `--purge` to the command is different, because that flag permanently deletes the member's data.